A greenhouse-monitoring daemon runs for weeks and asks Claude to explain odd sensor readings. To save a network call, its author fetched one Okta token at startup, stored it in a global variable, and wrote a function that always returns that variable.

That function does not suit how the Anthropic SDK handles Workload Identity Federation, the exchange of an Okta JWT for a short-lived Anthropic access token. Where the SDK's identity-token option takes a token provider (a function that returns the identity token), the SDK calls the provider each time the Anthropic access token approaches expiry. The provider should return a fresh Okta token on every call instead of caching one indefinitely.

In Python, the fix is to move the request to Okta's `/v1/token` endpoint inside the function and pass the function as `identity_token_provider` to `WorkloadIdentityCredentials`. Each renewal then presents a newly issued JWT.